Two symptoms in the Claude API point to the same cause: a user profile response that has neither `enforcement_status` nor `enforcement_actions`, and a `400` from the `enforcement_status[]` list filter. Inspect the request's `anthropic-beta` header. If it contains `user-profiles-2026-09-04` or an older user profiles beta, drop just that value and leave the remaining betas in place.